Phase 0 of the Canopy build plan, called Monorepo Setup, prepares the `generated-app/` directory, which the plan says must be a monorepo with npm workspaces. The coding agent writes a root `package.json` declaring the workspaces:

```json
{ "workspaces": ["shared", "backend", "frontend", "infrastructure", "e2e"] }
```

It also writes `tsconfig.base.json` with strict settings, scaffolds every workspace directory with its own `package.json`, and verifies that `npm install` resolves workspace references. The plan is in Anthropic's archived repository anthropics/riv2025-long-horizon-coding-agent-demo.